**Does the prompt in the Claude Code GitHub Action have to be a written-out instruction, or can I point it at one of my skills?**

You can point it at a skill. The `prompt` input of the Claude Code GitHub Action (`anthropics/claude-code-action`) takes either plain text or a skill invocation. Plain text looks like a sentence describing the job. A skill invocation starts with a slash, such as `/skill-name` for a skill stored in your repository or `/plugin-name:skill-name` for one shipped in a plugin.

```yaml
prompt: "/skill-name"
```

Either form counts as providing a `prompt`, which puts the action in automation mode, so Claude runs without waiting for an `@claude` mention. The checks on who can trigger runs still apply.